A group leader notices that her trainees rate nearly every premise of their own projects as safe, and she wants ground rules for more realistic scoring. The Risk Assessment and Assumption Analysis skill in Anthropic's Bio-Research plugin sets four critical rules for Phase 3, where each assumption receives a 1-5 risk level and a time to test in months. First, be brutally honest, and try to convince oneself of being wrong, not right. Second, distinguish between biological and technical assumptions. Third, consider whether technical assumptions might improve over time, since the skill notes that these can change as methods improve while biological facts won't. Fourth, note which assumptions depend on earlier assumptions succeeding. That last record is useful in Phase 4, where high-risk assumptions stacked in sequence count as a red flag.